**Turning a traffic log into two form entries**

An escape room company's hint bot reuses a long cached description of each room. Its log shows 30 million tokens a day. In the busiest minute, it used 900,000 input tokens, 600,000 of them read from the cache, and 40,000 output tokens. The developer needs more capacity and nearly types the daily figure.

On Claude Models on Google Cloud (Anthropic managed), the Claude Console's **Request higher limits** form wants per-minute peaks under **Peak tokens per minute**, not daily totals. **Input** leaves out tokens read from the cache, because for most models they don't count toward input-token limits. This is called cache-aware ITPM (input tokens per minute). For that minute, **Input** is 300,000 and **Output** is 40,000.

The values apply to each model chosen in **Which models?**. Organizations with HIPAA readiness, zero data retention, or customer-managed encryption keys can't use the form.